A machine learning engineer, Sam, got tired of confirming notebook runs and asked the team's administrator to add the notebook tool to the allowlist in their Claude Code `PreToolUse` hook. The entry is in place, yet VS Code still shows a small menu each time Claude wants to run a cell. Sam suspects a typo in the hook.

The menu is no sign of a typo. The tool is `mcp__ide__executeCode`, which the Claude Code CLI uses to run Python in the active Jupyter notebook's kernel. Its confirmation is a VS Code Quick Pick menu with **Execute** and **Cancel**, and it is separate from `PreToolUse` hooks.

The two checks do different jobs. An allowlist entry for `mcp__ide__executeCode` lets Claude propose running a cell. The Quick Pick inside VS Code is what lets the cell actually run, so Sam keeps selecting **Execute** for each call.